**Q: How do I turn off prompt suggestions in Claude Code? I typed `/settings` on a hunch and something opened, but tutorials say `/config`. Which one is correct?**

Either works. Claude Code 2.0.71, released December 16, 2025, added `/settings` as an alias for the `/config` command, so the two names run the same command. That release also added the control you are looking for: a toggle in `/config` to enable or disable prompt suggestions. Run `/config` or `/settings`, find the prompt suggestions toggle and switch it off. The same toggle turns suggestions back on. Both the alias and the toggle date from version 2.0.71.